build-integration is one of the skills in the GitBook plugin for Claude. It covers building, developing and publishing GitBook integrations. An integration, in this sense, is an app that runs inside GitBook. Such apps can add custom blocks, react to events, connect external services via OAuth and extend the editor.